# Code review: reconciling `post-session` receipts with the runner's completion counter

**Context:** a Claude Code self-hosted environment (public beta, Team and Enterprise plans), where a runner process executes cloud sessions on the team's hosts, each in its own child process. The change adds a `post-session` hook that logs how each session ended:

```bash
echo "$CLAUDE_RUNNER_EXIT_REASON" >> /var/log/session-receipts.log
```

A nightly job then discards every `interrupted` receipt as "did not complete" and raises an error if its completion tally differs from the runner's `sessions_completed_total` Prometheus counter.

**Comment 1: keep the hook.** For reporting a session's outcome, the `post-session` hook is the mechanism to use, in preference to the session lifecycle counters. This half of the change is fine.

**Comment 2: drop the equality check.** The hook and the counters classify clean handoffs differently. `CLAUDE_RUNNER_EXIT_REASON` is `interrupted` for four events: a release, a startup timeout, a server deassign, and an archive or delete that the poll noticed first. The runner's counters record those same events as `completed`, because the slot came back cleanly. Reconciling receipts directly against `sessions_completed_total` undercounts completions, so this job will report mismatches on a healthy fleet.

**Comment 3: document what the counter includes.** `sessions_completed_total` is broader than "exited with code `0`". It increments when:

- the child exits on its own with code `0`;
- the session is archived or deleted while the child is still connected;
- the runner releases the session at the idle timeout, the retire time or the `--kill-session-after-min` limit;
- a startup timeout occurs;
- the poll loop notices a server-side deassign before the child exits.

**Verdict:** merge the hook, and remove the direct comparison from the nightly job.